**Modular plays**

The plays in Claude Academy's AI-native SDLC playbook are modular. A play is one of the playbook's core units, grouped under the Plan, Design, Build, Test, Deploy or Maintain stage of the software development lifecycle (SDLC). Organizations may choose to prioritize transforming different stages at different times, based on their unique needs. Some plays do have dependencies, which each one names under "Prerequisites."